The team behind a furniture retailer's shopping assistant has just saved new safeguard settings on a workspace and wants to move customers over this afternoon. One part of the job is still open.

On Claude Models on Google Cloud (Anthropic managed), setting up Enterprise Frontier Safeguards (EFS), which is in beta, has three parts. The first adds cloud resources, the second turns on EFS for a workspace, and the third checks the setup. That check comes before real traffic.

The retailer's developer does three things for it. She sends test requests to the EFS workspace. She confirms that objects arrive in the company's own storage bucket. She also opens the Workspaces page in the Claude Console, selects the workspace, and checks that **Cases, transcripts** under **Data retention** shows that bucket.